**Q: A teammate mentioned that Anthropic publishes something that gets Claude to review mockups. What is it called, where does it live, and is it only for finished screens?**

That is the design-critique skill, part of the Design plugin in Anthropic's GitHub repository anthropics/knowledge-work-plugins. Its instructions are in the file `design/skills/design-critique/SKILL.md`. The skill gives structured design feedback on usability, hierarchy and consistency.

Finished screens are not required. The skill is meant for feedback at any stage, from exploration to final polish, so a rough early concept qualifies as much as a nearly complete layout. The Design plugin that contains it is designed primarily for Cowork, Anthropic's agentic desktop application, and it also works in Claude Code.